A two-person legal team at a software company has been drafting a long prompt for sorting NDAs and another for reviewing contracts, and neither is finished. Much of that work already exists in Claude's Legal plugin.

The plugin is built for in-house legal teams and speeds up contract review, NDA triage, and compliance workflows. It contains skills, and a skill teaches Claude to do one task in a team's way. NDA triage and contract review are both already written.

Once the team adds the plugin, either lawyer can run a skill in any chat by typing `/` followed by its name, for example `/triage-nda` or `/review-contract`. If their process differs from what the skills do, they can customize the plugin so that its skills follow their own steps.